**Q: So once Adspirer is set up in Claude, how do I actually launch something new? What does the request look like?**

With the Adspirer Ads Agent plugin, you create a campaign by asking for it conversationally. Adspirer's listing gives two example prompts. The first names a Google campaign type, a product, a target location and a daily budget:

```
Create a Google Performance Max campaign for luxury watches targeting New York with a $50/day budget
```

The second sets up LinkedIn sponsored content aimed at a job role and an industry:

```
Set up a LinkedIn sponsored content campaign targeting CFOs in the finance industry.
```

A built-in best practices skill guides campaign creation, and Adspirer says its safety confirmations ensure you always confirm before spending real money.